**I figured `axt-verify` just downloads the newest signing key from the Compliance API, so a key change would be invisible. True?**

No. Each `axt-verify` release has its keys built in and never reads a key from the API. A replacement of the ECDSA key on the Access Transparency transparency log (beta) therefore arrives with a new release.

Anthropic does three things on one date, called the switch date:

1. It starts signing with the new key.
2. It publishes the `axt-verify` release that carries the new key.
3. It reissues every organization's latest checkpoint, the signed statement that commits to the log's entries, under the new key. Logs that have not grown are included.

Even a quiet log gets a checkpoint signed by the new key, so upgrade `axt-verify` on the switch date.